**My self-hosted Claude Managed Agents server runs on Kubernetes. What's the minimum for logging in to HashiCorp Vault with its service account?**

With `secret_store.type: hashicorp_vault`, the `kubernetes` login method has one required setting: `secret_store.kubernetes.role` (`CMA_SECRET_STORE__KUBERNETES__ROLE`). It names the Vault role that the server logs in as, and you bind that role to the server's service account.

The other two settings have defaults. `secret_store.kubernetes.mount_path`, where Vault mounts the login method, is `kubernetes`. `secret_store.kubernetes.service_account_token_file`, the token the server presents at each login, is `/var/run/secrets/kubernetes.io/serviceaccount/token`. Set no other login method alongside it. With placeholder values:

```yaml
secret_store:
  type: hashicorp_vault
  prefix: cma/
  address: https://vault.example.com
  kubernetes:
    role: cma-server
```